A greeting-card text generator keeps a hand-maintained list of "models we can monitor" and blocks any model upgrade until someone confirms that traces will still flow. The move from `claude-sonnet-5` to `claude-sonnet-5-6` has been waiting on that check for a week.

The list can be retired. OpenTelemetry API tracing, in which the Claude API emits a span (a trace record) for each model request and each tool use that it runs, is available on every model. It covers both the Messages API and Managed Agents, with all models, on three platforms: the Claude API, Claude Platform on AWS, and Claude Models on Google Cloud (Anthropic managed).

What the team does need is a destination, meaning an OTLP endpoint with its credentials, that is enabled and covers the workspace where the card generator runs.